"We can do 20 to 30 times the things we did before" is an estimate of how Claude Code changed workload planning for a team at the cloud security company Wiz. The speaker, quoted in Anthropic's customer story, also said that the team's port of a 50,000-line Python PDF library to Go would never have happened without Claude Code, given the effort and time required. He is Liran Benodis, who leads Wiz's Data Security Posture Management team.